**The weekly rollup in Claude Tag triage**

The weekly rollup is scheduled by the second of the two Claude Tag triage setup messages, pasted after the message that gives the Slack channel its standing role. An example:

```text
@Claude every Friday at 3pm, post a summary of this week's requests: how many, top themes, and anything still unrouted, including posts that didn't tag you.
```

The closing words, "including posts that didn't tag you", turn the recap into a sweep. Requests that arrived without an `@Claude` mention are still caught.